`trackedMeetings` is a JavaScript `Set`, held in memory, that records which meetings the webhook example in the Zoom plugin for Claude (anthropics/knowledge-work-plugins) cares about. Whenever a meeting is fetched through `GET /api/meetings/:meetingId`, its ID is converted to a string and added, so that events for that meeting will be processed. A comment on the declaration warns that Redis or a database should take its place in production.

```javascript
// Track which meetings we care about (use Redis/DB in production)
const trackedMeetings = new Set();

// Add to tracked set (events for this meeting will be processed)
trackedMeetings.add(String(meeting.id));
```